**Q: I'm writing an internal style guide for our Claude integrations. Which parameter name should it treat as the official one for JSON replies? I've seen two spellings.**

List `output_config.format` as the official one. It is the canonical API-level parameter for JSON outputs, the structured outputs feature that holds Claude's reply to a JSON schema. With `messages.create()` it is written as `output_config: {format: {...}}`.

The second spelling, `output_format`, is real but narrower. It's a convenience parameter that some Claude SDK methods accept, `.parse()` being one example. A sensible rule for the guide is to allow `output_format` only on SDK methods that take it, and to use `output_config.format` when calling `messages.create()` or describing the API itself.